**Q: Can Claude send me files through the Telegram plugin for Claude Code, or only text? What are the limits?**

It can send both, using the plugin's `reply` tool. The tool takes `chat_id` and `text`, plus two optional inputs: `reply_to`, a message ID that gives native threading, and `files`, absolute paths of attachments. It returns the ID or IDs of the messages it sent.

Text is chunked automatically, and files go out as separate messages after the text. How a file appears depends on its type. Images ending in `.jpg`, `.png`, `.gif` or `.webp` are sent as photos with an inline preview, while every other type is sent as a document. Each file can be at most 50MB.